Who should a customer contact to stop prompts and Claude's responses from being stored at rest once a response has come back? On Claude Platform on AWS, the person to approach is the customer's Anthropic account representative. A customer calling the first-party Claude API directly uses the sales contact page, `https://claude.com/contact-sales`. What both are asking for is zero data retention, specifically Legacy ZDR. Storage needed for legal compliance or for combating misuse remains an exception to it.